**I'd love to follow what's happening with MCP Apps. When does the group meet, and where can I read the notes or chat?**

The MCP Apps Working Group, which maintains the official Model Context Protocol extension for interactive user interfaces, holds a tri-weekly Working Session on Wednesday at 08:00 Pacific. It runs 60 minutes and is used for specification review, roadmap discussion, and app/host feedback. Sessions appear on the MCP community calendar under the `#mcp-apps-wg` tag, at https://meet.modelcontextprotocol.io/tag/mcp-apps-wg. Agendas and notes are kept in a public MCP Apps Working Group agenda document, which the calendar entries link to. On Discord, the group's channel has the same name, `#mcp-apps-wg`.